Right after a batch is submitted to the Claude API, no results link, end time or cancellation time exists yet, so `results_url`, `ended_at` and `cancel_initiated_at` come back as `null`. The response does carry an `id`, a status and an expiry one day after creation, as this excerpt shows:

```json
{
  "id": "msgbatch_01HkcTjaV5uDC8jWR4ZsDV8d",
  "type": "message_batch",
  "processing_status": "in_progress",
  "created_at": "2024-09-24T18:37:24.100435Z",
  "expires_at": "2024-09-25T18:37:24.100435Z"
}
```

This is the starting state of a Message Batch in the Message Batches API.